A contractor named Luis is stuck on a pull request whose status wording he has never seen, and he has been messaging random teammates to ask who sets the review rules. Nobody is sure.

Claude Approvals gives him two direct routes. For a title he doesn't recognize (the title is the text beside the check's name), he can open the **Claude Approvals** check's summary, which states the cause and the next step.

For the owner of the rules, he can look at the policy file, which lives at this path in the repository:

```
.claude/approvals.yml
```

Seeing who last changed that file on the default branch is the way to find who maintains it. That is the person Luis should ask when the check says that a rule holds his pull request or that no rule applies to a file.